Clearing conflicts of interest at Anthropic used to mean that lawyers interviewed employees, with a bit of back-and-forth, about plans to consult or join a nonprofit board. In the workflow reported in December 2025, the employee instead submits a department, a manager and a description of the activity. Claude checks these against the conflict-of-interest (COI) policy framework, requests missing details when needed, and passes a recommendation through Slack to the lawyers for approval. The entry point is the legal team's Outside Business Activity Request Form.